One morning a veterinary clinic chain's admin bot began throwing exceptions of its own, because it matched each failure code against a fixed list and treated anything else as impossible. The bot calls the Claude Tag API, the beta API for Claude Enterprise organizations that manages Claude Tag in Slack.

That API can add values to an error's `error.details.error_code`, and to several `type` fields, at any time. The bot should read such a value as a plain string and keep running. When the code is unfamiliar, the HTTP status decides what happens next. In Python, given the status and the parsed JSON body:

```python
def next_step(status, body):
    code = body["error"].get("details", {}).get("error_code")
    if code in ("credential_already_exists", "domain_already_exists"):
        return "already added"
    if status == 429:
        return "wait for retry-after, then resend"
    return f"report HTTP {status} ({code})"
```